**Q: What can go in the `summary` block of a hillclimb state file? I want to record which variant won.**

Put the winning variant's id, such as `"v1"`, in `best_variant`. In the Claude API skill's hillclimb state schema v2, `summary` is an optional object in `state.json`, and each of its six fields is optional too:

```ts
summary?: {
  narrative?:       string,   // markdown
  best_variant?:    string,   // variant id
  headline_metric?: string,   // metric id
  test?:  SplitScore,
  val?:   SplitScore,
  train?: SplitScore,
}
```

`narrative` holds markdown text, `headline_metric` names a metric by its id, and `test`, `val` and `train` carry the score for each data split. A summary containing only `best_variant` is valid.